**Which field sets a workspace's External Storage or human review through the Admin API, and what do I authenticate with?**

The field is `inference_data_privacy`, and it goes on either workspace request:

```
POST /v1/organizations/workspaces
POST /v1/organizations/workspaces/{workspace_id}
```

In a Claude Console organization, setting External Storage or human review this way is a *sensitive action*, the Admin API's term for requests that can change access, weaken protections, or move data. Send it with an access token that has the `org:admin` scope.

A Console Admin API key can't make this change even when an admin has turned on **Allow API keys to perform sensitive actions**, because that key doesn't belong to a user or service account.